**Analysis Phase of the Debate Practice Simulator**

The Analysis Phase is the last of three phases in the Debate Practice Simulator, the React artifact that Claude creates in the Claude Academy debate practice example. It shows a performance breakdown with color-coded statistics across all three rounds. It also shows a round-by-round history of each challenge, the user's response and the evaluation, and it displays the opposition research brief with Claude's analysis of the strongest counterarguments.